**Side by side: Azure Key Vault CMEK on Claude Platform and Claude Enterprise**

Both Claude Platform and Claude Enterprise can use a customer-managed encryption key (CMEK) held in Azure Key Vault. The outline is shared: you create a key in your vault, give Anthropic access to it, and then put it to use in the product.

**What the two products have in common**

Three organization-level conditions come before setup in either case. CMEK has to be turned on for your Anthropic organization, the Compliance API has to be on, and Anthropic has to have approved the organization for Access Transparency.

**Where they differ**

| | Claude Platform | Claude Enterprise |
| --- | --- | --- |
| Role you need | Organization Admin | Owner or Primary Owner |
| Product-specific preparation | A workspace that retains data, ideally a new one | Knowing which features turn off or change |

The advice to prefer a new workspace on Claude Platform follows from how existing data is treated: it stays under Anthropic's key. A workspace that has already been in use can qualify if it retains data, but what it already holds remains under Anthropic's key.

On Claude Enterprise the preparation is about features. Some turn off or change under CMEK, and the Owner or Primary Owner should know which ones before beginning.

**Letting Claude Code do it**

Claude Code can set up the feature for you. Enter this prompt:

```text
/claude-api help me configure a customer-managed encryption key with Azure Key Vault
```